**Thinking silently switched off**

Imagine tool-loop code that copies only the tool call from Claude's reply into the next request. The call succeeds, yet the response carries no thinking block. A request ending with a prefill has the same result. In both cases the turn in progress lacks its opening thinking block, and the Claude API responds by serving the request with thinking off, with no error raised. This is a rule of extended thinking (`budget_tokens`): send the complete assistant turn back, starting with its thinking block.